An insurance company's gateway routes and logs incoming traffic by header, and the developer configuring it needs to know what calls to the firm's Claude screening service will look like. The service is an AI security server for Inference hooks, the Claude Enterprise feature in which Anthropic requests allow or deny verdicts over HTTPS.

Every request carries three fixed headers:

| Header | Value |
| --- | --- |
| `Content-Type` | `application/json` |
| `User-Agent` | `anthropic-dlp/1` |
| `Accept-Encoding` | `identity` |

Two other groups can appear alongside them. Any custom request headers that the administrator configured are included, which helps if the gateway expects a routing header of its own. Once the organization has a signing secret, the `webhook-*` signature headers are included too. The gateway should forward those to the server, which uses them to verify the signature.